**Q: Honestly, can't we just let the MCP tunnel's setup token expire by itself? Bothering an Owner seems like overkill.**

Waiting leaves a window open. The setup token lets the setup component add a certificate authority (CA) to your Claude Enterprise tunnel through the tunnel certificate API, which is in beta. Until the token is revoked or expires, anyone holding it can add or revoke a CA on the tunnel.

With the **Setup token** option, ask an Owner to revoke it as soon as setup passes. The control is under **Setup tokens** on the tunnel's page in claude.ai. Nothing depends on it afterward, since the running install doesn't need the token and neither do its certificate renewals.